A two-person equipment leasing business uses Salesforce, and its co-owner Tomasz wonders whether a deal review described in HubSpot terms applies to him, and which of his values it might overwrite.

It applies. On Salesforce, the cleanup checks in `crm-autopilot`, a skill in Anthropic's small-business plugin, read fields on the `Opportunity` object through the discover → describe → dispatch_readonly flow laid out in the skill's `salesforce-fields.md` file. Five checks map to these fields:

- Last activity: `LastActivityDate`, where null means nothing was ever logged
- Next step: `NextStep`
- Stage: `StageName`
- Close date: `CloseDate`
- Amount: `Amount`

`StageName` and `Amount` are flag only and never written. If Tomasz's emails suggest a lease grew in value or was signed, Claude points that out and leaves both fields as they are.